**A vending-machine restock trace that comes apart**

Claude plans restocking routes for a vending operator, using a Go tool that checks machine stock. The trace shows three disconnected pieces: the planning job, the Claude request, and the stock lookups that the tool times.

OpenTelemetry spans from the Anthropic SDK nest under yours when the SDK is called from inside one of your own spans. Start the planning job's span first and make the call while it is open.

The stock lookups need a Go-specific fix. The SDK's tool runner emits a span for each tool use and passes a `ctx` to the tool. Spans that the tool creates have to start from that `ctx` to sit under the tool span.

If nesting still fails, check the tracer provider, the object that creates spans and passes them to your exporter. It must be registered before the first call that you want traced.